Priya maintains a bank's customer video-appointment page. She wants more detail in the logs while she tests, wants the session cleaned up when someone closes the tab, and prefers her own message to the built-in pop-up when joining fails.

The Zoom Meeting SDK Web Client View covers this with advanced boolean options of `ZoomMtg.init()`, listed in the Zoom plugin's Client View skill. Four default to `false`: `debug` (debug logging), `patchJsMedia` (auto-apply media fixes), `disableCORP` (disable web isolation) and `leaveOnPageUnload` (auto cleanup on page close). One defaults to `true`: `isShowJoiningErrorDialog`, which shows an error dialog on join failure.

So Priya turns two on and one off, and copies the skill's own initialization values for media fixes and isolation:

```javascript
ZoomMtg.init({
  leaveUrl: '/meeting-ended',
  debug: true,
  leaveOnPageUnload: true,
  isShowJoiningErrorDialog: false,
  patchJsMedia: true,
  disableCORP: !window.crossOriginIsolated
});
```